**When exported managed settings fail to parse as JSON**

A large managed policy can arrive in telemetry as a string that a JSON parser rejects. Claude Code cuts `managed_settings.settings` at 8 KB of UTF-8, and the shortened text is no longer valid JSON. To detect this before parsing, check the Boolean flag sent alongside that attribute on the `claude_code.managed_settings_resolved` OpenTelemetry event: `managed_settings.settings_truncated` is `true` for a cut value and `false` for a complete one. Both attributes depend on `OTEL_LOG_MANAGED_SETTINGS=1` and Claude Code v2.1.274 or later.